**We already run traditional scanners on our web apps. What does Wiz's Claude-based attacker tool do differently?**

The tool is Wiz Red Agent, an AI-powered attacker from Wiz that uses Claude Opus to reason like a human pentester (penetration tester) across production web applications and APIs. As Anthropic described it on May 21, 2026, Red Agent analyzes application logic, chains steps together, and adapts to real-time server responses. The aim is to surface logic-driven flaws that traditional scanners miss. Alon Schindel, VP AI & Threat Research at Wiz, said: "By embedding frontier models into Wiz Agents, we're enabling organizations to defend at the speed of AI."